**How to complete the closing parts of the clinical trial protocol template**

These steps apply to FDA-Clinical-Protocol-Template.md in the clinical-trial-protocol skill of Anthropic's anthropics/healthcare repository. Throughout the template, italic instruction text is deleted, and bracketed example text is kept as written, tailored or removed.

1. **Write 10.1.12, Conflict of Interest Policy.** Describe how the study will manage conflicts of interest, covering both actual and perceived ones. Example wording is supplied and can be customized.

2. **Fill in 10.2, Additional Considerations.** Record anything the template does not already cover. Particular institutional requirements and requirements related to the Institutional Review Board (IRB) are the examples it gives.

3. **Edit 10.3, Abbreviations.** The supplied list reflects the abbreviations used in the template itself, so it needs customizing for each protocol. Remove every abbreviation the protocol does not use, and add each new one that it does use.

4. **Maintain 10.4, Protocol Amendment History.** This table captures changes of IRB-approved versions of the protocol under four columns: Version, Date, Description of Change and Brief Rationale. The Summary of Changes table for the current amendment is located in the Protocol Title Page.

5. **Compile 11, References.** List relevant literature and cite every publication referenced in the protocol text. Use one consistent, standard, modern format, which might depend on what the anticipated journal requires, for example N Engl J Med or JAMA. The template's preferred format is that of the International Committee of Medical Journal Editors (ICMJE).